Halfway through a webinar tool for a trade association, a contractor is asked to add text chat and recording. His React hooks handle joining and participants, and he fears he must drop them and rewrite everything.

He can keep them. `@zoom/videosdk-react` is designed to work alongside the core `@zoom/videosdk` package, so an app can use both. Hooks such as `useSession` and `useSessionUsers` cover common patterns, while advanced features go through the underlying client returned by `ZoomVideo.createClient()`. The Zoom plugin's React hooks reference shows the two together:

```tsx
import ZoomVideo from '@zoom/videosdk';
import { useSession, useSessionUsers } from '@zoom/videosdk-react';

const { isInSession } = useSession(topic, token, userName);
const participants = useSessionUsers();

const client = ZoomVideo.createClient();
const chatClient = client.getChatClient();
const recordingClient = client.getRecordingClient();
```

For the contractor's two new features, `client.getChatClient()` provides the chat client and `client.getRecordingClient()` provides the recording client. The `ZoomVideo` import comes from the core package.